# FAQ: What Claude Is Already Told When the Memory Tool Is On

The memory tool on the Claude API gives Claude a `/memories` directory of files that persist across conversations. It is enabled with the `tools` entry `{"type": "memory_20250818", "name": "memory"}`, and your application executes the file operations.

**Must my system prompt tell Claude to check memory first?**
No. Whenever the tool appears in a request's `tools`, the API adds a memory protocol to the system prompt for you. It opens with `IMPORTANT: ALWAYS VIEW YOUR MEMORY DIRECTORY BEFORE DOING ANYTHING ELSE.` It also asks Claude to record status, progress and thoughts while working, and to assume that the context window might be reset at any moment.

**Should I add an instruction about tidiness?**
Not at first, because the tool description already asks Claude to keep the directory organized. If clutter appears anyway, reinforce the point:

```text
Note: when editing your memory folder, always try to keep its content up-to-date, coherent and organized. You can rename or delete files that are no longer relevant. Do not create new files unless necessary.
```

**Can I narrow the subjects that get saved?**
Yes, through your prompt. A trip-planning assistant might say: "Only write down information relevant to the Lisbon itinerary in your memory system."

**Why did my handler receive `create` for a file that already exists?**
The tool description says that `create` "creates or overwrites" a file, so such calls are to be expected. The reference behavior is to answer `Error: File {path} already exists`. Replacing the contents instead is also a valid implementation choice.